Which URL, and whose credentials? A developer on a freight-quote chatbot knows what she wants switched off in an older Google Cloud project, and she has only her Anthropic token exported.

For Enterprise Frontier Safeguards (EFS, in beta), Google's data retention and data sharing settings are turned off through a Google endpoint, authorized with a gcloud access token:

```bash
curl "https://HOST/v1beta1/projects/PROJECT_ID/locations/LOCATION/publishers/anthropic/models/MODEL:setPublisherModelConfig" \
  -H "Authorization: Bearer $(gcloud auth print-access-token)" \
  -H "content-type: application/json" \
  -d '{
    "publisherModelConfig": {
      "claudeFeatureConfig": {"advancedAiEnabled": false},
      "dataSharingEnabledProvider": "MODEL_PROVIDER_UNSPECIFIED"
    },
    "updateMask": "claudeFeatureConfig.advancedAiEnabled,dataSharingEnabledProvider"
  }'
```

`HOST` and `LOCATION` both belong to the endpoint being changed, for example `aiplatform.us.rep.googleapis.com` with `us`. `MODEL` is the one Claude model affected, so she reruns the command for every project, model, and endpoint where either setting is on. If her company used the Cyber Verification Program, she would ask its Anthropic account team before making the change.